Talks, workshops, social events and associated online channels at Code with Claude 2026 are among the conference contexts where sexual language and imagery are deemed not appropriate. The event aims to be harassment-free and inclusive whatever a person's career stage or experience level, technology choices or professional background, religion or lack of one, native language, national origin, ethnicity, race, physical appearance or body size, disability or accessibility needs, sexual orientation, age, gender, gender identity or expression, or any other personal characteristic. Both positions are set out in the Code with Claude Code of Conduct, enforced by Anthropic.